`toolConfig.askUserQuestion.previewFormat` is a query option in the TypeScript Claude Agent SDK. It affects `AskUserQuestion`, the tool Claude calls to ask the user multiple-choice clarifying questions. Setting it adds a `preview` field to the question options, which gives an app a visual mockup to display next to an option's `label`. The option is unset by default. In that state Claude generates no previews, and the `preview` field does not appear on any option.

```typescript
const options = {
  toolConfig: {
    askUserQuestion: { previewFormat: "html" }
  }
};
```